**Q: Our encryption keys live on GCP. I see a `compartment_id` on each Workspace from the `anthropic_beta_workspaces` Terraform data source, and I believe we don't have to put it in our key configuration. Right?**

Right. On GCP and Azure, Anthropic enforces the compartment binding automatically, so you do not need to reference the value in your key configuration.

The `compartment_id` identifies a Workspace's encryption compartment, and the place you use it is AWS. When you configure an AWS KMS customer-managed encryption key (CMEK) that isn't bound to a user profile, you reference the Workspace's `compartment_id` in the KMS key-policy condition. That scopes the key to this compartment. The Anthropic Terraform provider exposes the value as a read-only string on each entry in the data source's `items`.